**Extra rows in `results.jsonl` tighten the interval**

A variant's `results.jsonl` in a `/claude-api hillclimb` flow can grow after its round is over. Appending more reps (repeated runs of the eval) narrows the interval around that variant's score. The baseline's `results.jsonl` should receive more reps as well, so that the comparison remains fair. Rebuilding the report finishes the job, because it recomputes from whatever rows are present. No new round directory is needed.